**Code review: a usage tracker for a compacting chat loop (Python)**

The pull request adds on-demand compaction to a chat service on the Claude API's Messages API. This beta feature (header `compact-2026-09-04`) summarizes a conversation into a signed `compaction` block when a request sets `"compaction": {"type": "summarize"}`. The tracker under review, run after every response from the Anthropic Python SDK, was:

```python
total += response.usage.input_tokens + response.usage.output_tokens
```

**Comment 1: the total undercounts.** A compaction response carries no reply, so both top-level values are zero and this line adds nothing. Add up the entries in `usage.iterations` to learn what the conversation consumed.

**Comment 2: the summary call is not free.** The description assumes compaction sits outside billing and rate limits. It is subject to both, exactly as a normal request is, and the `compaction` entry in `usage.iterations` reports it. Resending the block on following turns brings no further compaction charge, so none should be added per turn.

**Comment 3: the shared request builder leaks a field.** Every request currently includes this fragment, which reports what is left of a task budget:

```json
{"output_config": {"task_budget": {"remaining": 40000}}}
```

The API returns a 400 error when `output_config.task_budget.remaining` accompanies `compaction`. It returns the same status on later requests carrying the block, so drop the field from both.

**Comment 4: `context_management` must come off the compaction request.** The builder also sets that field for context editing, and a request can't hold both `compaction` and `context_management`. Note too that threshold compaction (`compact_20260112`) can't run on any request that carries a signed block.